**Joined a team with its own Managed Agents server. What do I ask the admin for?**

*First week on the job. Another engineer operates our self-hosted Claude Managed Agents server, and I don't want to ping her five times.*

One message with two questions covers it: what the server's address is, and how you should authenticate. Both answers come from the person who runs the server. The second question matters because the operator may use single sign-on, which has its own procedure for letting developers log in from a terminal.

While you wait, install the latest version of the `ant` CLI, a command-line client that can call the server. The CLI and the official SDK take the server address from the `ANTHROPIC_BASE_URL` environment variable, and they take an API key from `ANTHROPIC_API_KEY`.